**Requiring someone besides the author on every change**

To have every file in a GitHub repository need sign-off from a person who didn't author the pull request, match all paths with `"**"` and draw one seat from `humans` while excluding `"!pr/authors"`. In Claude Approvals that rule goes in the enforced root policy:

```yaml
# .claude/approvals.yml
version: 1
rules:
  - purpose: "A change takes one person who isn't an author."
    paths: ["**"]
    nested: inherit
    verdict:
      claude: comments
      seats: [{ count: 1, from: [humans, "!pr/authors"] }]
    advisory: [claude/code_review]
```

A duplicate with narrower `paths` and a higher `count` asks for additional approvers on selected paths. Organization rules that should survive this addition need `nested: inherit` in the organization policy beforehand, because repository rules can replace them.